The review-reputation skill in Anthropic's Small Business plugin uses three Zoho Desk calls. `getTickets` fetches tickets for the window, with `receivedInDays` set to 30 or 90 to match it and sorting by `recentThread`. `getThreads` is then run on tickets whose subject reads as a complaint, to get the verbatim wording. `getTicketsMetrics` supplies the open, overdue and on-hold counts for the header. The skill notes that `getTickets` rejects an `include` parameter, so extra fields must be requested with `fields`.